A CI pipeline or shell script cannot type a slash command into an interactive session, so running `/ultrareview` from automation needed a command-line form. Claude Code 2.1.120, released April 28, 2026, supplied one. A script could read the findings from stdout, request raw output with `--json`, and check the exit status, where 0 meant the run completed and 1 meant it failed. The subcommand that did this was `claude ultrareview [target]`:

```bash
claude ultrareview --json
```